# When a cost lever on the Claude API adds overhead

Several techniques for lowering Claude API spend work by adding a step: a search, a lookup, a sandbox or a second model. Each one has a condition under which it should be skipped, and most levers will not fit any given workload.

**Tool search** with `defer_loading` addresses many or heavy tool schemas. Below roughly 10K schema tokens, the search step is overhead, and the schemas are better left in place.

**Moving a reference document behind a tool or skill** helps when a large document rides along in every prompt. It stops making sense if each call needs most of the document and not just one section. It can also cost accuracy: if the eval shows misses on cases that hinge on rules the model has to go looking for, the document stays in the prompt.

**The Files API with code execution** is the route for tables and PDFs, while images are downscaled to what the task needs. A file with nothing to extract or compute gains only extra tokens from the sandbox.

**A subagent**, optionally running on a cheaper model, takes over one self-contained step whose intermediate results are bulky. The exception is a deciding model that needs to see those intermediates in order to judge well.

**The advisor tool** suits traffic that is mostly routine with a few hard cases. A cheaper driver model does the work and consults the advisor. The risk appears when no cheap signal exists to gate the consult, since the driver then has to spot the hard cases itself.